**Q: I'm on a Team plan and want to cut down the steps my engineers go through to start using Claude Code cloud sessions. Is there an admin switch for that?**

Yes, it's called Quick setup. It is an organization setting for Claude Code that removes steps from members' GitHub setup and cloud environment setup. A cloud environment is the saved configuration that controls network access, environment variables, and setup scripts for cloud sessions.

On Team and Enterprise plans, Quick setup is off by default, so someone has to enable it. An Owner of the organization does that with the **Quick setup** toggle at **Organization settings > Claude Code**, found at claude.ai/admin-settings/claude-code. If you aren't an Owner, ask one to turn it on.